A research programmer has been piling every convention and piece of domain knowledge into one long instruction file for Claude Code, and asks what really belongs there. The MacCoss Lab's pwiz-ai repository, which holds the AI context for the Skyline protein analysis software, splits the material in two. The CLAUDE.md file at the root handles environment setup and points Claude to the relevant documentation. It serves as the "lay of the land" and is not meant to be the expertise itself. That expertise lives in skills, an open format for giving agents capabilities and expertise. Brendan MacLean's skills follow a "reference do not embed" principle: each one points into a central documentation knowledgebase rather than duplicating content, which keeps them lightweight and easy to maintain.